Bidders testing a live auction site make two complaints: they must reach for the mouse to post a message, and new messages land below the visible area. The front-end developer wants to fix both.

The React `Chat` example in the partner-built Zoom plugin (anthropics/knowledge-work-plugins repository), built on the Zoom Video SDK for Web, has both behaviors. A handler attached to the input's `onKeyPress` sends the message when Enter is pressed without Shift, calling `e.preventDefault()` first:

```typescript
const handleKeyPress = (e: React.KeyboardEvent) => {
  if (e.key === 'Enter' && !e.shiftKey) {
    e.preventDefault();
    sendMessage();
  }
};
```

Here `sendMessage` is the component's function that posts the typed text. For scrolling, an empty `<div ref={messagesEndRef} />` sits after the last message, and a `useEffect` that depends on `messages` brings it into view whenever the list changes:

```typescript
const messagesEndRef = useRef<HTMLDivElement>(null);

useEffect(() => {
  messagesEndRef.current?.scrollIntoView({ behavior: 'smooth' });
}, [messages]);
```